Trimming the tool list once background work is over can break a rule of async tools on the Claude Messages API (Claude Opus 4.8 and newer). Picture a conversation in which `run_tests` was first answered with `status: "running"` and later received its final outcome. The call is closed, yet both `tool_result` blocks still sit in `messages`. Any request that carries a running result or a late result needs this entry in `tools`, finished or not:

```json
{ "type": "wait_20261101", "name": "wait" }
```

That entry is the wait tool.